**Q: Where exactly does Claude fit into Amira's reading comprehension features?**

A: Anthropic's case study on Amira Learning lists three uses in the Amira reading tutor. The first is generating comprehension dialogues, in which Amira asks students thoughtful questions about passages they have read, focusing on skills aligned with educational and state standards. The second is content analysis, where Claude analyzes texts to match specific comprehension skills with appropriate passages. The third is creating instructional content: Claude generates questions, hints and response pathways that maintain pedagogical rigor while keeping the learning experience individualized.